A sign-making workshop receives orders on a website, then retypes the dimensions into desktop cutting software. The developer automating this expects one set of rules to cover both halves.

There are two sets. The beta toolsets in the Python and TypeScript SDKs each sit on a separate tool. The browser toolset rests on the browser use tool, which has member tools and a `browser_state` block. The computer toolset rests on the computer use tool, which comprises 17 tools and has coordinates and image limits. Each tool has its own security considerations, so both need a review.

The limits differ in practice. The SDK does not resize a computer toolset's images, and the API rejects one over the model's limits. On the browser side, the URL policy sees only `navigate` calls. Both toolset instances can go in `tools` in one request, with calls routed by `toolset_name`.